The procedure for replacing the serving certificate authority (CA) of the self-hosted Agent Proxy for Claude Code also repairs a group of setup errors, provided you take from it just the two new `interception-ca` files and nothing else. Apply it in that limited form when the proxy reports CA problems such as `the CA's key must be RSA`, `omits CertSign`, `combined CA PEM`, `not a CA`, or `lacks a subject key identifier`.